**Deploy step for an Agent Skill: just upload and done?**

Upload, then record it. Uploading through the Skills API (`/v1/skills`) gives the Agent Skill workspace-wide access, and that API also handles version management. The second half of deployment is documenting the Skill in your internal registry, a catalog that your organization maintains itself. At deployment, the entry should state three things:

- **Purpose:** the workflow that the Skill supports
- **Owner:** the team or individual responsible for maintenance
- **Version:** the version currently deployed

Both actions come after the Skill has passed its security review and testing, and the monitoring stage follows.